**Running `ant auth status` with a Bedrock region**

`ant auth status` shows whether the `ant` CLI's Amazon Bedrock setup is in effect. Give it the region setting that your real command uses, then confirm that the `Bedrock` row carries `(active)`.

```bash
ANTHROPIC_BEDROCK_REGION=us-west-2 ant auth status
```

The check matters because the region can be overridden. `ANTHROPIC_API_KEY`, `ANTHROPIC_AUTH_TOKEN`, an `ant` profile (`--profile` or `ANTHROPIC_PROFILE`), Workload Identity Federation variables and other cloud platforms' settings all take priority and can steer a request away from Bedrock.